Connecting a third-party (3P) Claude Desktop deployment to GitHub requires the organization's own GitHub OAuth app client ID, with the device flow turned on. To limit Claude to read tools, the administrator uses `readOnly`. To reach a GitHub Enterprise Server instance, the subfield is `host`, and to select what loads, it is `toolsets`. All three belong to the built-in GitHub connector, a `managedMcpServers` entry with `server` set to `github`. Version 1.25927.0 added it on 2026-08-04, along with Setup window configuration.